**Claude for Desktop MCP log directory**

Claude for Desktop writes its logging related to the Model Context Protocol (MCP) to log files in a directory that depends on the operating system. On macOS the directory is `~/Library/Logs/Claude`. On Linux it is `~/.config/Claude/logs/`. These files are the place to check for errors when an MCP server configured in the app misbehaves, for instance when its tool calls fail without a visible message.